**Q: Our drift detector flagged a Claude Tag channel going from `null` to `{"type": "mention_only"}`, and everyone swears they changed nothing this week. Possible?**

Yes, and it doesn't need a recent change. A person can have chosen a reply mode in Slack that wasn't stored, such as before the channel was set up. The Claude Tag API (beta, for Claude Enterprise organizations only) returns `null` for `reply_mode` while the channel stores no mode, and a later read can return the person's choice in place of `null`.

That earlier choice also applies while the JSON reads `null`, so in this case Claude was already following `mention_only` before your detector saw it. A move from `null` to a mode therefore doesn't prove that the channel's behavior changed between the two reads.